**Q: I assumed examples speak for themselves. Once they're in my Claude prompt, do I need to say anything about them?**

Yes. Include a line that tells Claude which qualities of the examples to copy. Consider a coffee company's app on Claude Platform whose review replies should sound like its roaster, Sam. Its prompt introduces Sam's sample replies like this:

```text
Each example shows a review and the reply Sam posted. Match Sam's
voice and length.
```

The first sentence says what the examples are. "Match Sam's voice and length" names the two qualities that Claude should take from them. In your own prompt, write a similar line naming the qualities you care about, and place it with the examples.